Getting live previews in Claude Managed Agents is a choice each stream connection makes for itself when it opens; it is not a session-wide setting. The client names every event type it wants previewed, and only `agent.message` and `agent.thinking` qualify. Asking for a different type, such as `agent.tool_use`, yields a 400, and so does sending over 100 values. Each type is passed as its own occurrence of the `event_deltas[]` query parameter.